A `federation_rule_id` that does not exist, one that names an archived rule, and one that the JWT is not authorized for all draw the same `401 authentication_error` from Claude Platform's Workload Identity Federation token exchange. Covering the three cases with one error prevents enumeration of rules. To resolve it, confirm the `fdrl_...` ID in the Claude Console and make sure the rule has not been archived.